New seasonal staff at a garden-center chain start tomorrow and need the plant-care plugin in Claude. The company's own encryption key is currently unavailable, and plugin uploads are failing. The developer assumes access changes are frozen too and drafts an apology.

They are not frozen. In the Plugins API for Claude Enterprise, installation settings control who can use an organization-owned plugin, either for the whole organization or for one group. They work normally even while the customer-managed encryption key is unavailable:

```
GET    /v1/organizations/plugins/{plugin_id}/installation_settings
POST   /v1/organizations/plugins/{plugin_id}/installation_settings/{target}
DELETE /v1/organizations/plugins/{plugin_id}/installation_settings/{target}
```

The `GET` accepts the `read:plugins` scope, and `POST` and `DELETE` accept `write:plugins`. The developer can set the group's value tonight. Other work has to wait for the key: archive downloads, creates, version creates, and served-version changes return `400` with `cmek_key_disabled` or `cmek_key_network_blocked`.